**Q: Where do I make Claude Desktop ask before it searches the web? And could I use the same place to turn on a tool our admin disabled?**

In third-party deployments, which use the organization's own model provider, Claude Desktop v5.11492.0 (2026-11-12) added Web search and Web fetch under Connectors in the + menu and in Customize > Connectors. Each person can set either tool to Always ask or Blocked there.

You can't use it to undo an admin's restriction: your choice can't loosen the `builtinToolPolicy` or `disabledBuiltinTools` settings. If your deployment runs on Bedrock, you will see only Web fetch in the list, with no Web search entry.